Capital letters, digits and underscores are the characters to use when you name the variable that holds a model gateway key for self-hosted Claude Managed Agents on Kubernetes. The name must also be unclaimed, since the server chart turns down one that it or the server already uses for something else, such as `HTTPS_PROXY`. Write your choice in the `var` field under `inference.credentials.env`:

```yaml
inference:
  credentials:
    supplier: env
    env: { var: LLM_GATEWAY_KEY }
```